**Pre-launch checklist for an agent's built-in tools**

Run through these four checks before the first real session of an agent built on Claude Managed Agents.

**1. Confirm the release status and platform.** Managed Agents is in beta under the header `managed-agents-2026-04-01`. It is offered on the Claude API, Amazon Bedrock and Claude Platform on AWS. It is not eligible for zero data retention (ZDR), with one exception: self-hosted Managed Agents under Legacy ZDR. Sessions are stateful resources, and their transcripts stay until you delete them.

**2. List the tools that the task requires.** The built-in toolset, `agent_toolset_20260401`, arrives with everything enabled. When the agent needs only a few tools, turn the baseline off and name the ones to keep:

```json
{
  "type": "agent_toolset_20260401",
  "default_config": { "enabled": false },
  "configs": [
    { "name": "bash", "enabled": true },
    { "name": "read", "enabled": true },
    { "name": "write", "enabled": true }
  ]
}
```

**3. Decide how each remaining tool's calls are approved.** A `configs` entry can carry a `permission_policy`. Depending on the policy, the tool's calls run with no confirmation, wait for confirmation, or go to the server, which evaluates each call. The field is `permissionPolicy` in the Java and PHP SDKs and `PermissionPolicy` in the C# and Go SDKs.

**4. Expect long results to be cut short.** Once a tool's output passes 100,000 characters, which is about 25,000 tokens, the platform writes it to a file in the sandbox automatically. The model is handed a truncated preview together with the file's path, and the full content can be read from that path.